"Claude Rearview Roadmap Review: December 2026", an Anthropic webinar scheduled for December 17, 2026, came with a list of what attendees would learn. The list included which recent launches are ready to turn on, together with the admin settings that come with them. It also named what changed across Claude apps, enterprise controls and the Claude Platform, and where to find setup guides for everything the session covers.